**Q: My MCP server needs the model's sampled reply to match a schema. What's the usual trick?**

Give the model a single tool and require a call to it. SEP-1577 (Sampling With Tools, created 2025-09-30) called this the most common workaround: with one tool and `tool_choice: "required"`, the output is guaranteed to be a tool call whose inputs conform to the tool's input schema.

The SEP enables this for Model Context Protocol sampling, where a server asks the client for a completion. In `sampling/createMessage`, pass the tool in `tools` and set `toolChoice` to `{ mode: "required" }`; the client's `sampling.tools` capability is what allows these params. One limit applies: tool inputs must be an object with properties, so you have to pick at least a name for your outputs, which interacts with your prompting strategy.